Priya, a backend developer, wants Claude's shell commands kept away from most of her disk. She opens the settings panel for this in Claude Code, makes a change, and gets an error where she expected a confirmation.

She is using Bash sandboxing, which runs Claude's shell commands in a sandbox that limits where they can write and which hosts (websites or servers) they can reach. The `/sandbox` command can fail to save a change to these settings, and the wording of the error points to the fix:

* `Sandbox settings can't be changed here`: certain sandbox keys are set in managed settings or with the `--settings` flag.
* `Sandboxing needs WSL2`: the Linux distribution has to move from WSL1 to WSL2.
* `Sandbox settings not changed`: Claude Code couldn't save the change to `.claude/settings.local.json`.

Priya reads the exact message first, because each one has a different remedy.